Some webhook receivers are a poor fit for a consent handshake at runtime, such as an app that was registered through a dashboard or a gateway able to prove that it controls its origin. Such receivers are still subject to endpoint verification, which the MCP Events Extension (SEP-3415, Final, created 2026-10-05) requires before webhook delivery is activated. For these cases the extension offers three other routes: the allowlist path, the out-of-band path and the well-known path.